# `it is too long to hand to PowerShell on Windows` in Claude Code

Claude Code on Windows has two messages about command length:

```
it is too long to hand to PowerShell on Windows
on Windows, one this long runs only if it can be checked whole
```

Both mean that the command was rejected because of how long it is, and both have the same fix. Ask Claude to put the long text in a file and then run a short command in place of the long one.